**Telling whether a bucket record's removal has begun**

Expect a 400 response the first time you try to delete the External Storage (the record Anthropic keeps of your Amazon S3 bucket) after detaching that bucket from every Enterprise Frontier Safeguards workspace. EFS is in beta. For such a `draining` bucket the error alone doesn't tell you where things stand, so fetch the record through the Admin API. If removal is under way and irreversible, `status.removal_started` is `true`. If the field is `false`, follow the instructions in the message of the error, which is named `external_storage_in_use`.